False positives are a risk when many subgroups are tested with no adjustment for multiplicity, and so such results call for caution. An interaction p-value below 0.10 leads to a description of the difference along with a note that the finding is exploratory. Wherever the results appear, they carry an exploratory label and an acknowledgment of limitations, and their place is among the exploratory analyses. Anthropic's clinical-trial-protocol skill (life-sciences repository) gives these interpretation and reporting rules in 9.4.7, Sub-Group Analyses.